**Setting Claude Code plugin options from the shell**

Someone who installs a plugin from a terminal sees no configuration dialog, and may instead see a line containing `userConfig options not yet set`. That output means the options declared under `userConfig` in the plugin's manifest still lack values. The fix after the fact is piping a JSON object to `claude plugin configure --values-stdin`. To avoid the gap in the first place, add one `--config KEY=VALUE` argument per option to the installing command, `claude plugin install`, which never asks interactively.

```text
--config KEY=VALUE
```